**Keeping coding sessions inside the project**

Rafael leads a small development team at a weather service. In Claude Desktop Code sessions, Claude has sometimes opened files from an old copy of the codebase elsewhere on a laptop and mixed outdated functions into its work. He has been adding "only look in this folder" to every prompt.

Claude for Government offers an admin setting in place of the reminder. Release 2026.09.25.1 added **Block reads outside workspace folders** under Sessions and access. It stopped Claude's file tools in a Claude Desktop Code session from reading outside the session's project folder and the Allowed workspace folders.

Rafael asks his admin to turn the setting on and to include in Allowed workspace folders any shared folder the team needs Claude to read. The setting is described for Claude's file tools in Code sessions specifically.